When telemetry is turned off and Claude Code connects directly to the Anthropic API, auto mode relies on the server-side classifier by default; this default dates from Claude Code 2.1.282. Someone in that situation who does not want auto mode to use the server-side classifier can opt out by setting `CLAUDE_CODE_AUTO_MODE_SERVER=0`.